**Questions and Answers: How Much Weight a `/claim-chart` Output Carries**

*What does the skill produce?*
The `/claim-chart` skill belongs to the litigation-legal plugin in Anthropic's GitHub repository anthropics/claude-for-legal. It builds or reviews a patent claim chart (infringement, invalidity, or review) or a civil element chart for any cause of action or defense. Each cell carries a pin cite, and detecting gaps is the priority output.

*Is the chart a finding or a contention?*
No. The notice that Claude is told to place at the top of every output, without dropping or softening it, begins: "This chart is a draft for attorney analysis and verification, not a filed contention, an MSJ brief, an opening statement, or a legal opinion." MSJ stands for motion for summary judgment. The notice also calls every mapping a lead that the attorney must verify.

*Are the listed elements authoritative?*
They come from pattern jury instructions, the Restatement, or the claim language as parsed. According to the notice, the controlling authority in the user's jurisdiction may differ and always controls, whether that is CACI, NYPJI, the circuit's pattern charge, the governing statute, or a Markman order construing patent terms.

*Does a flagged gap mean the claim fails?*
The notice says: "Gap detection is a starting point for discovery or a motion; it is not a conclusion about the merits."

*Why might a chart show many flags?*
The default favors over-flagging, which the skill calls a two-way door because the attorney clears flags in review. Under-flagging is a one-way door. Its examples are a complaint filed without plausibility on an element, an MSJ response served without evidence for a disputed element, and a case tried without proof of damages.